**How long the 100-question run takes**

Mei, a graduate student, starts a notebook cell shortly before a lab meeting and wonders whether it has stalled. She is running the end-to-end evaluation from the Claude Cookbook's Retrieval Augmented Generation guide (July 2, 2024), in which a judge model grades generated answers against reference answers. The evaluation covers 100 questions. In the recorded run, with Claude 3 Haiku generating and Claude 3.5 Sonnet judging, each question took roughly 5 to 6 seconds, so the whole pass needed several minutes.

Running accuracy prints along the way:

```
Processed 30/100 questions. Current Accuracy: 0.6000
Processed 40/100 questions. Current Accuracy: 0.6750
```

Her figures will differ on current models. A full run can also hit rate limits, depending on usage tier, and anyone conserving tokens should consider skipping the full end-to-end evaluation.